**A user types something while my loop is idle, waiting on an async job after Claude's `end_turn`. Hold their message or send it? We run more than one model, Claude Haiku 5.5 included.**

With async tools on the Claude API, it depends on whether a call that you answered with `"status": "running"` has a result ready:

- If none is ready, send the user's message as usual. The call stays running.
- If one is ready, put its `tool_result` block before the user's text in the same message.

Claude Haiku 5.5 is the exception to the second case. It disregards a late result more often when the user's text is in the same message. On that model, send the ready result in a request of its own, then send the user's text after Claude's response.